To find out which inventory account each holding belongs in, a Tres Finance user is taken through one of two lists, depending on cost basis mode. An organization that tracks inventory per asset (`by_asset`) reviews its asset classes, with similar assets grouped together. One that tracks inventory per wallet (`by_wallet`) reviews its wallets, grouped by what they are used for. The user names the inventory account for each item. This walk-through is Step 4a, "Inventory Strategy", of the `tres-erp-rule-suggestions` skill in the TRES Finance plugin for Claude Code.